**`app.callServerTool`**

`callServerTool` is a method of `App`, the JavaScript browser client in the MCP Apps SDK. It lets an MCP App, the interactive UI an MCP server renders inside a Claude conversation, call a server tool through the host. The method takes the tool's `name` and `arguments`, and the awaited result can be rendered by the UI. In this dice example, `lastArgs` holds the arguments and `show` draws the result:

```js
let lastArgs = { sides: 6, count: 1 };
show(await app.callServerTool({ name: "roll_dice", arguments: lastArgs }));
```